**Same report, every week. Can Claude Cowork handle the repeat?**

Yes. Claude Cowork lets you schedule a task, which means taking a recurring deliverable and putting it on a cadence. A report that you produce every week is the kind of work that fits.

The Claude Academy course "Introduction to Claude Cowork" offers scheduling as one of its hands-on exercises to try within the week: pick a deliverable that keeps coming back and schedule it. The course pairs this with a second option for a different need. Running Cowork in the cloud, which is in beta and available on eligible plans, lets you hand off something from your phone when it comes to mind off-hours.